Which privacy policy covers the data that leaves Claude when it shows a map or the weather? The answer is Google's, and it applies to weather content just as it does to maps, since a single provider stands behind both kinds of result. An administrator of a Claude Team or Enterprise plan who is tracing this data flow will find that the provider is Google Maps.